**Surgical redlines**

In Anthropic's claude-for-legal repository, the `vendor-agreement-review` skill describes surgical redlines as narrow contract edits: striking a word, inserting a phrase, or restructuring a subclause. According to the skill, edits of this kind signal "we have specific asks" and are faster to read, understand and accept. Its tie-breaking rule is "When in doubt, smaller." The skill adds that a client who gets a surgical redline trusts that the contract was read carefully, whereas a client handed a wholesale replacement wonders whether it was read at all.